The harvest-tracking app at a vineyard calls `claude-fable-5-1`, and a sister project uses a Mythos model. Pickers send notes like "Block C, Syrah, 410 kilos," which the developer wants as clean fields on either model family.

Structured outputs on Claude Platform cover both. The feature makes Claude's response follow a JSON schema that accompanies the request. Supported Fable models are `claude-fable-5`, `claude-fable-5-1` and `claude-fable-5-2`. Supported Mythos models are `claude-mythos-preview`, `claude-mythos-5`, `claude-mythos-5-1` and `claude-mythos-5-2`. With the Anthropic Python SDK, a Pydantic class provides the schema:

```python
import anthropic
from pydantic import BaseModel

class Pick(BaseModel):
    block: str
    grape: str
    kilos: float

client = anthropic.Anthropic()
note = "Block C, Syrah, 410 kilos"

response = client.messages.parse(
    model="claude-fable-5-1",
    max_tokens=4096,
    output_format=Pick,
    messages=[{"role": "user", "content": f"Extract the harvest entry from: {note}"}],
)
print(response.parsed_output)
```